Reviewing a colleague's pull request for an online auction app on Windows, Chidi notices that the code attaches a window when the auctioneer starts presenting but does nothing when the presentation ends. He wants to point to the missing half.

The app uses the Zoom Video SDK for Windows, and the Zoom plugin guide in Anthropic's knowledge-work-plugins repository shows the cleanup. Inside `onUserShareStatusChanged`, the callback that delivers `pShareAction` (the object representing one share stream), the app checks for `ZoomVideoSDKShareStatus_Stop`. It then gets the canvas from the share action and unsubscribes the same window handle it subscribed earlier:

```cpp
else if (status == ZoomVideoSDKShareStatus_Stop) {
    // Unsubscribe when share stops
    IZoomVideoSDKCanvas* shareCanvas = pShareAction->getShareCanvas();
    if (shareCanvas) {
        shareCanvas->unSubscribeWithView(shareHwnd);
    }
}
```

The method name is `unSubscribeWithView`, with a capital S. The canvas comes from the share action because share streams are not reachable through user objects.